**Being lenient seems friendlier: can my entry bundle reader skip past leaves it doesn't recognize in the Access Transparency log?**

A verifier shouldn't. When it reads raw leaf entries from the beta transparency log, for example from an entry bundle (the consecutive length-prefixed entries served by `GET /v1/compliance/transparency_log/tile/entries/{index}`), it rejects two things. One is an entry whose first byte is a version it doesn't know. The other is a leaf whose `type` is neither `anthropic_access` nor `cmek_preserve`, the two Access Transparency event types.

```python
import json

def check_entry(entry: bytes) -> dict:
    if entry[0] not in (0x01, 0x02):
        raise ValueError("unknown leaf version")
    leaf = json.loads(entry[1:])
    if leaf["type"] not in ("anthropic_access", "cmek_preserve"):
        raise ValueError("unexpected leaf type")
    return leaf
```